A confirmation about health data appears during portal setup, and the admin at an appointment-scheduling company is tempted to click through it. Most of the company's customers are salons and repair shops, but some are medical practices whose messages include patient details.

The confirmation carries weight. An organization that processes protected health information (PHI) doesn't get Enterprise Frontier Safeguards (EFS). Confirming in the Verification Portal that an organization doesn't process PHI rules out HIPAA readiness for that organization, and the choice is hard or impossible to reverse.

Because some customers' traffic includes PHI, the company should plan to split that traffic before it accepts the EFS terms on Claude Platform. EFS is not a HIPAA-eligible service and is not covered under a Business Associate Agreement (BAA), so PHI must not go to a workspace that uses EFS, including PHI sent on behalf of customers.